A backend engineer named Tobias kept per-user data in a server-side map keyed by a header value his MCP server received on each request. He wants to know whether that approach fits the design the Model Context Protocol accepted.

SEP-2567, an MCP proposal created on 2026-03-11 and now Final, removes the protocol-level session concept and the `Mcp-Session-Id` header. State that used to be scoped implicitly to a session is replaced by explicit state handles. The server mints a handle, an identifier for a piece of state, and returns it. The model then carries that identifier and passes it into later calls. Under this design Tobias would key his map on an ID that his own tool returns, not on the header. Because the SEP is a historical record, he should confirm current requirements in the MCP specification and its changelog.